Three dental offices have agreed to pilot a recall-reminder writer and pay for the Claude usage themselves. The developer has their office managers' email addresses in a spreadsheet and needs to let exactly those people connect.

On Claude Platform, that means adding them as test users of the Linked billing app (beta). With the Admin role, the steps in the Claude Console are:

1. On the OAuth apps page, open the app.
2. Go to the **Settings** tab and locate the **Test users** list under **Who can link**.
3. Type the email address of a person's Claude account and click **Add**, once per person.
4. Click **Save changes**.

The address has to be the one on each manager's Claude account. Each manager links an organization where they have the Admin or Billing role, and their organization pays for requests billed to it.